To find a specific Claude Platform on AWS request in AWS CloudTrail, you need the ID that CloudTrail indexes. The same ID is the one to use with other AWS tooling and when contacting AWS support. It is the primary request ID, returned in the `x-amzn-requestid` response header. A conversation with Anthropic support calls for the secondary ID instead, which arrives on the same response in the `request-id` header.